**Q: After I've gone through the use cases in the ai-governance-legal interview, is there anything I can give our product team? And does it ask who approves what?**

Both come up in Part 3 of the cold-start interview, in the ai-governance-legal plugin of Anthropic's claude-for-legal repository. The governance tier question asks whether approval is tiered, with some things the team can approve, some going to legal and some needing the board, or whether it is case by case.

If you didn't upload a use-case registry, the skill offers at the end of Part 3 to write a standalone use-case registry and red-lines doc you can share and maintain. It holds the content just captured (approved, conditional, never), formatted so product teams and PMs can check before they propose something.